The best-practices summary in the plugin-dev agent triggering guide condenses its advice for Claude Code plugin agents. The frontmatter `description:` should stay flat prose with a short summary of trigger scenarios. Detailed scenarios go into a "When to invoke" section in the agent body, written as prose bullets. Both explicit triggering (the user asks) and proactive triggering (the assistant invokes the agent without being asked) should be covered. Scenarios describe situations the agent should respond to, and they are kept separate from output format.